Writing a typed parser for a satellite imaging company's finance service, a developer guessed that the list of Claude Enterprise reporting categories would arrive as a bare JSON array. The real response is an object with two top-level fields.

List Project Tag Keys, an Admin API endpoint in the project tags beta, returns one object per tag key (a category such as `team`) inside a `data` array, next to a `next_page` field:

```json
{
  "data": [
    {
      "type": "project_tag_key",
      "id": "tkey_011CBw5RtN2mKq8sHbYx3LdZ",
      "key": "team",
      "allow_any_value": true,
      "created_at": "2026-11-12T16:40:09Z",
      "archived_at": null
    }
  ],
  "next_page": null
}
```

The parser needs six fields for each tag key: `type`, `id`, `key`, `allow_any_value`, `created_at` and `archived_at`. In this example `archived_at` and `next_page` are both `null`, so the types for those two fields must accept that.